**`tool_result`: two fields and the assistant turn ahead of it**

`tool_result` is the content block through which an application hands a tool's output to Claude in the Claude API's client-side tool use pattern, where the application runs the tool itself. The block sits in the `content` list of a user-role message. Its `tool_use_id` repeats the `id` of Claude's `tool_use` block (the request to run the tool), and its `content` holds the result as a string. Anthropic's Python support chatbot first appends an assistant message carrying Claude's response content.

```python
self.session_state.messages.append(
    {"role": "assistant", "content": response_message.content}
)
self.session_state.messages.append(
    {
        "role": "user",
        "content": [
            {
                "type": "tool_result",
                "tool_use_id": tool_use_id,
                "content": f"{result}",
            }
        ],
    }
)
```